More than one million lines of code suggested by AI were implemented at a single company within a 30-day span, according to a customer story published by Anthropic. The company was Ramp, which builds a financial operations platform, and the tool that produced the suggestions was Claude Code. The number counts AI-suggested lines that Ramp actually implemented during those 30 days.